A 404 when looking up a custom role listed on a Claude Enterprise group can mean that a different organization under your parent organization owns the role. Groups span the parent organization, but every organization has a role catalog of its own, so your Admin API key cannot fetch such a role. The IDs you resolve into names and permissions through the custom role endpoints come from the group's `role_ids` field.